**A symbol, two hashes down: setting the content mode for Claude API tracing in Ruby**

Two details decide how the OpenTelemetry content mode is written for an Anthropic Ruby SDK client. The first is its form: the mode is a symbol with a leading colon, like `:content`. The second is its position, which is one hash deeper than settings such as the tracer provider.

```ruby
Anthropic::Client.new(open_telemetry: {tracer_provider: OpenTelemetry.tracer_provider, traces: {content_mode: :content}})
```

The symbol is assigned to `content_mode:`, a key that belongs in the `traces:` hash of the `open_telemetry:` option.